**Q: Typical latency on our Claude API service is fine, but a few tasks take far longer than the rest. Which setting fixes the tail?**

No single setting does, so first find out why those tasks are slow. The cause picks the lever:

- **Long work:** use limits and signals.
- **Variance:** use hedged requests, where a second attempt is sent once a task reaches a deadline.
- **Stalls:** look at retry settings, leave rate-limit headroom, and move compaction off the user's path.

Your application's timing logs, with per-call timestamps and `usage` objects rolled up per task, are an unbilled place to begin the diagnosis. The typical wait and the slow tail respond to different levers.